Comparing an old configuration file with the current chart's defaults, a coffee roaster's developer can't find the place where the connection's identifier used to go, and worries the upgrade will create a duplicate.

The roaster's batch-tracking server reaches Claude through an MCP tunnel on Claude Platform (research preview), installed with a 1.x release of the Anthropic Helm chart. Chart 2.0.0 relocated the tunnel ID, the value beginning `tnl_`. Before upgrading, edit `values.yaml`: delete `api.wif.tunnelId` and put its value under `tunnel.id`.

```yaml
tunnel:
  id: tnl_...
```

Forgetting the move would not produce a second tunnel. With `tunnel.id` unset, the chart's setup component reuses the ID saved in the `mcp-tunnel` Secret whenever it re-runs. The reason to make the edit is that `values.yaml` then accurately records which tunnel the release uses. The same upgrade also calls for changing the federation rule's scope to `workspace:manage_tunnels`.